An executive assistant wonders how a busy leader can ask an AI agent for changes to a speech briefing without leaving the communications staff out of the loop. Anthropic's September 29, 2026 article gives a case from Asana. The communications team asked Chief Product Officer Arnab Bose to review a briefing document for a speaking engagement. He @-mentioned an AI agent on the task and asked it to also factor in his talk track from an earlier talk. His message was brief because he had used that agent many times and the material was already in the Work Graph, Asana's map of tasks, projects, goals, and conversations. A communications colleague could see both his request and the agent's response, and could go back and forth with the agent at the same time.